**What Anthropic's client SDKs add over raw HTTP**

*I'm comfortable writing HTTP clients. What would an official SDK for the Claude API actually save me?*

Header management comes first: Anthropic's official client SDKs send the authentication, `anthropic-version` and `content-type` headers automatically. They also give you type-safe request and response handling, built-in retry logic and error handling, and streaming support. Request timeouts and connection management are covered as well.

One header stays your responsibility. If you authenticate with a Developer API key scoped to the organization, pass `anthropic-workspace-id`, the ID of the workspace the request runs in, yourself. With direct HTTP you would set that header along with the three the SDK otherwise handles.